**My Claude Fable 5.2 agent has a dozen tool definitions. How can I estimate what a request weighs in input tokens?**

Use token counting, the Claude Platform feature that estimates a request's input tokens. The estimate includes the request's tools, so you don't have to add up the names, descriptions and schemas in the `tools` parameter by hand.

It helps especially in your case. The Claude API automatically includes a tool use system prompt when a request uses `tools`, and Anthropic's pricing table gives that prompt's size for many models, but Claude Fable 5.2 isn't among them. Token counting also works for models that the table leaves out. Treat the number as an estimate of input only, since output tokens are billed on top.